Host ports 18501, 18080 and 16080 map to container ports 8501, 8080 and 6080 when Anthropic's computer use demo is started for verification. The same command passes in the API key along with `WIDTH=1024` and `HEIGHT=768`:

```sh
docker run -d --name cu-verify \
  -e ANTHROPIC_API_KEY=$ANTHROPIC_API_KEY -e WIDTH=1024 -e HEIGHT=768 \
  -p 18501:8501 -p 18080:8080 -p 16080:6080 computer-use-demo:verify
```

Two steps come first: `docker build . -t computer-use-demo:verify` produces the image, and `docker rm -f cu-verify` clears an old container. This setup comes from the `verify` skill in the computer-use-demo directory of the claude-quickstarts repository.